**Walkthrough: Company 101, heading by heading**

Company 101 is the name that the initiating-coverage skill, in Anthropic's financial-services repository, gives to pages 6-17 of its equity research report. It is built in Phase B of Task 5 (Report Assembly). Eight sections are copied verbatim from the Task 1 research document, each under a level 1 heading, and chart images come from the `task4_charts/` folder.

Company Overview opens the run, and `chart_05_company_overview.png` follows its paragraphs at 6 inches wide. Company History is handled the same way with `chart_06_company_timeline.png`. Management Team takes `chart_07_org_structure.png`, which is narrower at 5 inches.

Products & Services changes the pattern. Its first paragraph is added, then `chart_08_product_portfolio.png` at 6 inches, then the remaining paragraphs. Customers & Go-to-Market returns to the simple layout, with `chart_09_customer_segments.png` at 6 inches after the text.

The next two sections carry two charts each. Industry Overview has `chart_10_market_size_evolution.png` after its first paragraph and `chart_11_industry_trends.png` after the rest, both 6 inches wide. Competitive Landscape has `chart_16_competitive_positioning.png` (6 inches) after its first paragraph and `chart_17_market_share.png` (5 inches) after the remaining ones. Market Opportunity comes last, with `chart_15_TAM_sizing.png` at 6 inches.

That list names ten chart files, which falls inside the skill's expected outcome for Phase B: pages 6-17 finished, roughly 12 pages, 6-8K words and 8-12 embedded charts.